**So live and past cobrowse sessions come from two separate endpoints in Zoom's API, not one shared list. Have I got that right?**

Yes. The Zoom Cobrowse SDK API has one path for each kind. `GET /cobrowsesdk/live_sessions` lists live sessions, and its operation ID, the name given to the operation in the OpenAPI document, is `Listlivesessions`. `GET /cobrowsesdk/past_sessions` lists past sessions under the operation ID `Listpastsession`. Watch the spelling if you refer to these IDs in your own work: the live one ends in a plural "sessions", whereas the past one ends in a singular "session". Both endpoints appear under the Sessions tag in the Cobrowse SDK API reference that ships with the partner-built Zoom plugin in Anthropic's knowledge-work-plugins repository.